Code that builds its own HTTP requests, with no SDK and no `ant` CLI in between, has to declare the beta itself when it calls a managed agent endpoint. First check the page for the feature being called, because any header instructions given there are the ones to follow. Otherwise, add the standard line to every request:

```http
anthropic-beta: managed-agents-2026-04-01
```

That value, `managed-agents-2026-04-01`, is the required beta header for Claude Managed Agents.